Domain entry changes in Claude Tag reach Slack threads within about a minute. A domain entry is a rule in a Claude Tag Bundle that allows or blocks Claude's network requests to the hosts it names, and it's managed through the Claude Tag API, a beta limited to Claude Enterprise organizations. The change isn't reserved for conversations that begin later. Threads that are already open receive it as well, which means a task Claude started under the old rule continues under the new one.